**Q: Someone's email address isn't that sensitive, so posting it in a claude-tag-plugins issue without asking is allowed, right?**

No. The Code of Conduct for anthropics/claude-tag-plugins names publishing others' private information, "such as a physical or email address", without their explicit permission as unacceptable behavior. Its other examples of unacceptable conduct are sexualized language or imagery and sexual attention or advances of any kind; trolling, insulting or derogatory comments, and personal or political attacks; and public or private harassment. A final, broader example covers other conduct that could reasonably be considered inappropriate in a professional setting, so behavior does not have to match one of the specific items to be unacceptable.